`Ctrl+O` opens the transcript view in Claude Code, which is the place to check a hook's outcome. For a hook that succeeded, look for any `systemMessage` text it returned, keeping in mind that only some events show it. A `Stop` hook's `additionalContext` field appears on a `Stop hook says` line. To confirm that the hook actually ran, check for its effect, such as a file that has been reformatted.